**Q: If I set a SlickTrip alert through Claude, I'll hear about it by email or text, right?**

Yes. SlickTrip, the travel-price plugin listed in the Claude marketplace, emails or texts you when an alert fires. Two events trigger that message: a price you are tracking drops, or a seat you are tracking opens up. SlickTrip does the checking on its own after the alert is set, so you do not need to rerun the search to find out. If you picked email and would rather get texts, or the reverse, you can change the alert's channel later.